**How do I restrict Anthropic's compliance review notices to a date range?**

The List Review Notices endpoint in the Claude API's beta Compliance API, `GET /v1/compliance/review/notices`, takes four optional date-time query parameters. All of them compare against `created_at`, the time Anthropic sent the notice:

- `created_at[gt]` returns only notices after the given time.
- `created_at[gte]` returns notices at or after the given time, and also slightly older ones.
- `created_at[lt]` returns only notices before the given time.
- `created_at[lte]` returns only notices at or before the given time.

Watch out for `created_at[gte]`, since it is the only loose boundary of the four. Its extra older results are there so that a poll misses no notice.